A script sometimes needs an answer from a Claude Code conversation that already took place, such as a summary of the changes made in it. The session's ID identifies the conversation, `--output-format json` makes the reply parseable, and `jq -r '.result'` extracts the answer text. The piece that delivers the new prompt to the stored session non-interactively is `claude -p --resume`:

```bash
claude -p --resume <session-id> --output-format json "summarize what we changed" | jq -r '.result'
```